Anthropic's `pptx` skill, published in the anthropics/skills GitHub repository to guide Claude's work on PowerPoint decks, has a firm rule about slide titles: "NEVER use accent lines under titles." An accent line here is a decorative rule drawn beneath the title text. The skill describes such lines as "a hallmark of AI-generated slides" and directs Claude to use whitespace or background color in their place.